Delete a Memory, a beta endpoint of the Claude API, removes a memory but does not delete that memory's versions. The List Memory Versions endpoint still returns them for as long as they are retained. Each version is kept for at least the version retention period, counted from when the version was written. The exception is deletion of the memory store itself, in which case that minimum does not apply.